**Should I tag every message my app sends with `origin: { kind: 'human' }`? Some are typed by users and some are generated by my code.**

Tag only the ones a person typed. Claude Agent SDK for TypeScript 0.3.337 changed auto mode so that it reads a message sent with this origin together with the question from Claude that the message answers:

```ts
origin: { kind: 'human' }
```

For example, when Claude asks a question and your user types a reply, sending that reply with this origin has auto mode read the question and the reply as a pair. Messages that your code generates should not carry `origin: { kind: 'human' }`.